**Why won't `/ultrareview` upload my checkout? My current branch is a symbolic ref.**

That refusal is intended as of Claude Code 2.1.285. A symbolic ref is a git reference that points at another reference rather than directly at a commit. The 2.1.285 release changed `/ultrareview` on macOS and Linux so that symbolic refs are left out when it uploads a local checkout. When the branch you currently have checked out is itself a symbolic ref, the command refuses the checkout and shows an explanation. The change was listed for macOS and Linux only.